Every 20 seconds while idle, the files behind the display are read again, and the same rereading happens at the end of a turn and whenever a command has just written. Those three triggers keep the view current without anyone pressing anything. This is how the early-access live progress pane of the Code Modernization plugin updates, and it is why the pane's set of buttons includes none for refreshing.